Three chores often remain after a first sort of Google Drive: redundant copies, stale files and meaningless names. Each can be handled by continuing the conversation with Claude in Chrome. Ask it to trash duplicates, all together or individually, after you have confirmed the version to keep. Ask it to put anything unopened for more than a year in an Archive folder, which clears the main view and deletes nothing. Ask it to rename files like "Screenshot 2023-04-12" according to their contents so they are easier to search.